**Getting `.env` into a Claude Desktop worktree**

A Claude Desktop Code tab session with **Worktree** turned on runs in an isolated copy of the Git repository. If the work in that copy needs a gitignored file, `.env` being the typical example, you can have such files included when new worktrees are made. The way to do it is to add a file named `.worktreeinclude` at the root of the project.